**Keyless setup finished, key still in use**

On her laptop, a developer tests the new keyless login for a genealogy site's record transcriber. Calls to the Claude API succeed even when she deliberately points the setup at a bogus identity token, which suggests the token is not being used at all. Her shell profile still exports a personal key.

Workload Identity Federation loses to two environment variables in the Anthropic SDK's credential precedence. When `ANTHROPIC_API_KEY` or `ANTHROPIC_AUTH_TOKEN` is set, the SDK authenticates with that value and does not exchange the identity provider's JWT. To federate, she removes both from the environment:

```bash
unset ANTHROPIC_API_KEY
unset ANTHROPIC_AUTH_TOKEN
```

Assigning an empty string is not a substitute, because an empty value can still win its precedence slot and cause authentication to fail.